**Q: I send `/usage` through the TypeScript Agent SDK with my API key and get only text. A colleague gets a structured object too. What's different?**

Authentication is the likely difference. The assistant message for `/usage` holds the report as text in `message.content`. Claude Code adds `usage_report`, a structured copy typed as `SDKUsageReport`, only when all three conditions hold:

- The session authenticates with a claude.ai credential.
- The credential shows a known plan type or carries the `user:profile` scope.
- The account isn't on usage-based billing.

API-key sessions like yours get the text without the field, and so do versions before Agent SDK v0.3.273. Read the field when present and fall back to the text:

```typescript
function readUsageReport(msg: SDKAssistantMessage) {
  return msg.usage_report ?? msg.message.content;
}
```